**Permission modes at the start of a conversation in the Claude Code VS Code extension**

A permission mode governs when Claude asks for your approval. In the Claude Code extension for VS Code, the mode that new conversations begin in comes from `claudeCode.initialPermissionMode`. Like every extension setting, its full name carries the `claudeCode.` prefix, and you change it by searching VS Code's settings for that full name.

The setting has no default value. It accepts four modes:

- `default`, which selects **Manual** mode; `manual` is an alias with the same effect
- `plan`
- `acceptEdits`
- `bypassPermissions`

The last value depends on a second setting. `bypassPermissions` needs `claudeCode.allowDangerouslySkipPermissions` to be on, and that setting is `false` out of the box. Turning it on adds Bypass permissions to the mode selector. It is meant only for sandboxes with no internet access, so a machine that can reach the internet should keep it off.

Where you store the starting mode matters as much as which value you pick. From extension v2.1.225 onward, VS Code takes `claudeCode.initialPermissionMode` from your user settings and disregards any value saved in the workspace. A project that sets `plan` at workspace level therefore has no effect on those versions. Windows connected to WSL, an SSH host, or a dev container have their own rule: there, the value belongs in VS Code's remote settings.

As an example, someone who wants each new conversation on a local project to begin in `plan` searches for `claudeCode.initialPermissionMode`, sets `plan` in user settings, and leaves `claudeCode.allowDangerouslySkipPermissions` at `false`, since only `bypassPermissions` calls for it.